`BetaMcp` gathers the client-side MCP helpers for the Anthropic C# SDK. They convert Model Context Protocol (MCP) objects from your own client into Claude API types. `BetaMcp.ListToolsAsync(mcpClient)` supplies tools for `client.Beta.Messages.ToolRunner()`, `BetaMcp.Messages(messages)` converts prompt messages, `BetaMcp.ResourceToContent(resource)` makes a content block, and `BetaMcp.ResourceToFile(resource)` makes a file object for upload. The helpers ship in the separate `Anthropic.Mcp` package, and the MCP client comes from the official `ModelContextProtocol` package:

```bash
dotnet add package Anthropic.Mcp
dotnet add package ModelContextProtocol
```